Async tools in Claude Managed Agents (beta) require no change to a custom tool's definition. The tool keeps its usual fields: `"type": "custom"`, `name`, `description` and `input_schema`. The feature, which lets a client message the agent while a slow tool runs, is turned on when the session for the agent is created. This Python definition works as written:

```python
{
    "type": "custom",
    "name": "deploy",
    "description": "Deploy a Git branch to staging",
    "input_schema": {
        "type": "object",
        "properties": {
            "branch": {"type": "string", "description": "Branch name"},
        },
        "required": ["branch"],
    },
}
```